An operations director named Aiko promised her event-planning team an AI assistant in Slack, but the switch for it in admin settings can't be turned on, and hovering shows "Your organization's policy doesn't allow changing this setting."

That text means a compliance configuration on the Claude organization has locked **Enable Claude Tag in Slack**, the switch for Claude Tag. Aiko first checks which Claude organization the Slack workspace is paired (connected) to. If it's the wrong one, an Owner there can revoke the pairing so that the workspace can be paired to the right one. Revoking deletes the workspace's Claude data, including memory, channel configurations, sessions and routines, and it can't be undone. If the workspace is already paired to the intended organization, Aiko asks the account team about creating a separate Claude organization without that configuration and connects the Slack workspace to it instead.